**Which surface a user's cost came from**

Claude Enterprise organizations can see where each user's spend arose through labels such as `science`, `claude_meetings`, `chat_cowork_unified`, `claude_design`, `claude_in_chrome`, `office_agent`, `cowork`, `claude_code` and `chat`. Claude Tag in Slack is written with a hyphen, `claude-tag`. Work that Claude Security runs for the organization is `cc_security_autopatch`. Usage without a known surface can show as null or, in some cases, "other". The legacy endpoint `/v1/organizations/analytics/user_cost_report` puts these labels in the `product` field, which stays null without `group_by[]=product`.